Run 3 of Anthropic's Claude Code Migration Kit (C → Rust, 2026-06-11) translated 7/7 files, 2,513 lines of Rust, compiler-blind. The Step 4 survey build reported 2 errors in round 1 and 0 in round 2, and 11/11 tests passed on the first Step 5/6 run. The kit's RUN-NOTES.md attributes the small round-1 count to the amended rulebook, saying that Run 2's rule fixes translated clean the second time.